**Why a declared scheduled run has no effect (TypeScript Agent SDK)**

If your application sends a prompt with `subkind: "scheduled-trigger"` on its `task-notification` origin and Claude Code disregards the declaration, look at the process environment. Either the process started without `CLAUDE_CODE_HOST_SCHEDULED_RUN`, or its environment contains `CLAUDECODE` or `CLAUDE_CODE_CHILD_SESSION`. If only the reason token went missing, check its format: uppercase letters, digits, hyphens, an empty string or more than 32 characters all fall outside the 1 to 32 lowercase letters or underscores allowed for `fireReason`. Declaring runs requires TypeScript Agent SDK v0.3.280 or later.

```typescript
fireReason: "catch_up" // kept
fireReason: "Catch-Up" // not kept
```